Organizations that have passed one of Anthropic's verification programs can use a version of Claude Fable 5.1 reserved for them, and its name is Claude Mythos 5.1. The two names refer to one underlying model, so a verified team comparing them will find identical specifications and identical prices. Verification is the requirement that comes with the Mythos name, and availability of Claude Mythos 5.1 is limited to verified organizations.